Imagine giving the same long, intricate prompt to two language models. One can refer back to more text while writing, so it has more room to process a prompt like that. The other has less "working memory," which might restrict how it copes with the length or how well it stays coherent over many conversational turns. The property that differs between them, and that applies to Claude as to other language models, is the size of the context window.